**`WorktreeCreate` and `WorktreeRemove` hooks in Claude Code**

`WorktreeCreate` and `WorktreeRemove` are hooks that a Claude Code user defines in `settings.json`. They serve projects kept in a version control system other than git, such as Mercurial, Perforce or SVN. With the two hooks defined, those projects get the same session isolation that Claude Code's native git worktree support gives to git projects.